A Google Cloud identity connection is the Claude Tag feature that lets Claude call Google Cloud APIs through workload identity federation. Claude presents a short-lived identity token to a workload identity pool that you create, exchanges it there, and uses the result for its API calls. No service account key is stored in Claude. The token names two things: your organization and the agent making the request, where an agent is Claude's identity in one Slack channel. Which tokens get accepted is decided by your pool's attribute condition.